Microsoft Foundry offers thinking titles in beta through the Messages API, and so do Claude Models on Google Cloud (Anthropic managed) and Claude Models on Google Cloud (Google managed). On all three, availability is listed as "All models". A thinking title is a short status line saying what Claude is working on, streamed during reasoning on Claude 4 and later models. Getting titles takes a streamed request, `thinking.display` set to `"titles"`, and the `thinking-display-titles-2026-12-01` beta.